**Attributing advisor cost across many queued tasks**

A developer submitting a large set of coding tasks together, each allowing a faster Claude model to ask a stronger one for a plan, can still see what every task consumed. Each item carries its own per-iteration breakdown, which matters because top-level `usage` fields count executor tokens only. The breakdown is `usage.iterations`, and the combination making this possible is batch processing with the beta advisor tool (`advisor_20260301`), which the Claude API supports.